The loaner laptop that Felix received was nearly full. After he brought over his Claude history, several chats opened without the PDFs he had attached to them.

Low disk space explains it. During an import in Claude Desktop on third-party (3P), versions 5.11492.0 and later don't copy an attached file if free disk space would fall below 512 MB. The unzipped export also takes up room on the same disk until the import ends.

Felix frees up disk space, imports the same file again, and clicks **Import as my own**. The import adds a second copy of each affected session, this time with its attached files, and the first copy stays. He should keep both imports under **Import history** in **Settings > Import & export**, because removing either one deletes sessions.